A desktop support lead at a university wants Claude Desktop to refuse any add-on that an unknown author packaged. So far she has been inspecting laptops one by one.

Claude Desktop on 3P (third-party deployments) has a managed configuration key for this: `isDesktopExtensionSignatureRequired`, labeled "Require signed extensions". It is a boolean that defaults to `false` and has existed since version 1.2581.0. Set to `true`, it rejects desktop extensions (`.dxt` and `.mcpb` files) that are not signed by a trusted publisher.

She should review the university's plugins before turning it on, because `true` stops every plugin's `.mcpb` bundle, and a signature does not exempt a bundle. Hooks keep running, but a hook cannot check an action through a server that has been stopped. By default, such actions go ahead.